A server name that describes the integrated service or API, avoids specific features, carries no version number or date, and can be inferred easily from the task description is what Anthropic's mcp-builder guide asks for in Node/TypeScript MCP (Model Context Protocol) projects on v1 of the SDK. A GitHub integration becomes `github-mcp-server`, and Jira and Stripe give `jira-mcp-server` and `stripe-mcp-server`. Each follows the mandatory lowercase, hyphenated format `{service}-mcp-server`.